**One argument for a conversation that keeps growing**

Arjun writes an interview-practice bot in Python. Every new answer lengthens the message history, and the whole conversation is resent to the Claude API each turn. He wants earlier text reused without tracking by hand where the reusable part ends.

Top-level auto caching is the simplest way to start prompt caching, the feature that stores a processed prefix server-side for cheaper reuse. He passes `cache_control` on the request itself in the Python SDK:

```python
r = client.messages.create(
    model=MODEL,
    max_tokens=512,
    system=SYSTEM_PROMPT,
    tools=TOOLS,
    messages=messages,
    cache_control={"type": "ephemeral"},
)
messages.append({"role": "assistant", "content": r.content})
```

The API places a single breakpoint, the marker that ends the cached prefix, after the last cacheable block, and slides it forward as the conversation grows. The capitalized names are Arjun's own model, prompt and tool list. Auto caching pays off only if the prefix is actually stable, so a timestamp or request ID in his system prompt would defeat it.